The integer `42`, passed as an MCP (Model Context Protocol) tool argument and exposed in a header, reads `Mcp-Param-Count: 42`, with no Base64 wrapper. A floating-point value behaves the same way (`Mcp-Param-Value: 3.14159`), and so do booleans (`Mcp-Param-Flag: true` and `Mcp-Param-Flag: false`). This plain-text form for numbers and booleans in `Mcp-Param-{Name}` headers is among the value encoding cases of SEP-2243, HTTP Header Standardization for Streamable HTTP Transport, created 2026-02-04. Being Final, that SEP does not reflect protocol changes made afterward.